**Prompt B beat prompt A on accuracy in our eval of a Claude app that spots cancellation requests in chat. Before I ship B, is there anything left to check?**

Check how B earned that lead. A variant can win on accuracy while quietly giving up recall for precision, which here would mean fewer false alarms but more real cancellation requests missed. It may also have shifted the false-positive rate. Accuracy alone hides both changes.

Give each confusion-matrix metric its own column in the report: precision and recall on the positive cases, specificity on the negative cases, the false-positive rate, and accuracy. With A and B side by side across those columns, the tradeoff becomes visible, and you as the owner can decide whether missed requests or false flags matter more for this flow.